Some pK–12 educators want to teach AI fluency to the people they work with, and they need workshop material to do it. Claude Academy has a course for this role that supplies a ready-to-run workshop kit based on the 4D Framework. An educator planning to lead such training for colleagues should look in the Claude for K-12 collection for "AI Fluency for pK-12 Train the Trainer."